**How to start an AI project: Kristy Crabtree's advice from the IRC**

Kristy Crabtree is Global Lead of Technology for Programs at the International Rescue Committee (IRC). Her team worked on a pilot in Burkina Faso in which Claude was used to build offline HTML dashboards for health facility data. When Anthropic asked what she would tell organizations trying to work out where to begin with AI, she gave advice that can be arranged as four steps.

1. **Choose something you can judge.** Crabtree said there is no perfect place to start. She recommended beginning with something that is easy to measure, or where it is easy to know whether it is working well or not.

2. **Look for the painful task.** She suggested thinking beyond "the immediately shiny thing" and looking at what staff find annoying and painful to do. Her reason was that staff are then able to do more of the work they want to do.

3. **Spend time defining the problem.** The IRC already understood the problem in Burkina Faso well, and it still spent a majority of its time defining that problem. By Crabtree's account, this took a lot more time than developing the dashboard, which she called the easiest part of the process.

4. **Bring a cross-functional team together where you can.** A cross-functional team draws its members from different specialties. Crabtree gave two benefits: the result is better than what one person would have built alone, and people are bought in because they developed their own judgment during the process. In Burkina Faso, she said, health professionals working with measurement professionals came up with better ideas, such as tracking targets versus actuals and associated grants.